Dispatchers at a courier firm use Claude all day, and the operations manager wants the firm's own code to decide which requests go through. A developer considers a browser extension, then asks what the platform offers instead.

For Claude Enterprise organizations, and only for them, the answer is Inference hooks. The developer builds an AI security server: an HTTPS service that the firm runs and Anthropic calls. The traffic is inbound. For each governed request, the server receives a signed `POST` that carries the conversation transcript, applies the firm's rules, and responds with a verdict of allow or deny. When file checks are on, a file frame (the request sent for a covered file) reaches the server in the same manner.

The work covers three things: the request and verdict schemas, signature verification, and the operational contract. An administrator then configures the server's URL as the endpoint.